**My Zoom RTMS app will cover meetings and webinars. I figure the meeting scopes are enough for both. True?**

No, webinars have their own scopes. The Realtime Media Streams (RTMS) quickstart in the Zoom plugin for Claude has you open Scopes → Add Scopes in your General App, search for "rtms", and add four meeting scopes:

- `meeting:read:meeting_audio`
- `meeting:read:meeting_video`
- `meeting:read:meeting_transcript`
- `meeting:read:meeting_chat`

An app that uses webinars also needs the four webinar counterparts:

- `webinar:read:webinar_audio`
- `webinar:read:webinar_video`
- `webinar:read:webinar_transcript`
- `webinar:read:webinar_chat`